Suppose a finance team using Claude Enterprise wants a research summarizer skill and finds that it isn't available at all. One cause is that a capability the skill depends on, such as web search, file reading, or running code, has been left off organization-wide. Skills cannot run without their required capability, so admins should review each capability alongside the dependent skills when switching it on.